**When your seat doesn't include Claude Code**

Access to Claude Code depends on the seat you hold in the organization currently selected. If that seat lacks Claude Code, there are two ways forward. Members of a second organization can use the **Switch organization** control on the page. Everyone else needs an Owner of the organization to give them a seat with Claude Code included. The message that signals this situation reads "Claude Code isn't available on your account".